**Who decides on a tool call when a request sets no preference**

A developer who passes tools to the Claude API and says nothing about when to use them leaves that decision to the model. On every turn, the model (Claude Opus 5.6, for example) picks between making a tool call and answering directly. The choice is made anew each turn, so a tool call in one turn can be followed by a direct reply in the next. This behavior comes from the `tool_choice` parameter, which takes the following value when omitted:

```json
{"type": "auto"}
```